A procurement lead asks why a software contract was amended two years ago, but the amendment's text never says. She would like the history to tell her what changed without making up a motive. Mode 1 of the amendment-history skill, the summary of all changes in the commercial-legal plugin of Anthropic's claude-for-legal repository, gives each amendment its own entry. The entry has a one-sentence purpose, drawn from the recitals or clear from context, and the template tells Claude: "If not stated, omit rather than guess." Her amendment's entry would therefore carry no purpose line. It would still list the material changes, each with a section reference: for a changed provision, what it said before and what it says now in plain English; for an added one, what it does; and for a deleted one, what was removed and why it matters.